Asking for a Claude API application to be made faster counts as permission to edit it, whereas asking a question or typing only the subcommand does not. A user who writes "make it faster" gets changes made in the code, and a user who asks "is fast mode worth it for us?" gets an answer with nothing modified. Even after a request for changes, anything that raises cost stays a priced proposal until a chosen cost limit covers it. These rules govern `/claude-api latency-optimize`.